**Video Creation Skills: an overview**

Video Creation Skills is a plugin listed in the Claude plugin marketplace on claude.com. With it, Claude makes videos that are branded and narrated and that carry word-synced captions, meaning captions timed to the individual spoken words.

The listing names five kinds of video. Concept explainers present an idea. Product demos show software in use. Tutorials teach a task, launch clips accompany a release, and 9:16 reels use the tall, vertical aspect ratio that the name gives. Narration and word-synced captions belong to the plugin's description of its videos as a whole and are not tied to one of the five types.

Product demos differ from the other types in that the listing says where their footage comes from. The plugin records them from the user's own software, and it names three places it can record: a web app, a macOS app or a terminal. A browser-based product, a desktop application for macOS and a command-line tool each match one of those three.

Branding is handled at the start. Video Creation Skills builds the user's brand kit first, before it makes videos, so the kit already exists when an explainer, demo, tutorial, launch clip or reel is produced. In the plugin's order of work, the brand kit precedes the videos.